A learner who wants only Claude Code tutorials, or only courses about the Claude Platform, can ask Claude to narrow Claude Academy content along two lines: by kind (course, lesson, tutorial, or use case) and by product (Claude, Claude Cowork, Claude Code, the Claude Platform, and others Academy covers). Translated pages on academy.claude.com never turn up in the search, because the Claude Academy connector covers English content only.